**Resumable Messages: how it is enabled and which terms cover it**

Resumable Messages is a beta feature of the Claude API. Among other things, it can let another model take over a turn that Claude refused. A request turns it on with this beta header value:

```text
resumption-2026-10-08
```

Because the feature is in beta, Anthropic provides it under the customer's existing agreement, for example the Commercial Terms of Service, together with the Beta Services section of the Service Specific Terms.